When an error or interrupt cuts a model request short in a Claude Managed Agents session on Amazon Bedrock (beta), the final buffered event never arrives, so a client showing a live preview should treat the terminal `span.model_request_end` as its close. In the normal case, the full content is found in the buffered event with an id matching `event_id`. The fragments streamed beforehand are delivered on a best-effort basis, can cease partway, and reach only connections opted in through `event_deltas`; they are the `event_delta` events.